Library internals are one exception to the versioning conventions of the Anthropic Go SDK, the Go client for the Claude API. The package generally follows SemVer (semantic versioning). Some of its internals, however, are technically public without being intended or documented for external use, and a backward-incompatible change to those internals may be released in a minor version.